**Will a malformed customer ID fail the same way on each platform?**

On four of them it will. Send `not-a-profile` where an end customer's `uprof_` ID belongs, and you get status `400` with error type `invalid_request_error` from the Claude API, from Claude Platform on AWS, from Claude Models on Google Cloud (Anthropic managed), and from a Microsoft Foundry deployment hosted on Anthropic. Each of these runs the user profile ID check on every request. A malformed value is only one of the cases that can fail it. Don't extend this expectation to Amazon Bedrock or the Google-managed offering on Google Cloud without checking how they handle the ID.